Before a deck can be rendered or graded, the agent has to produce it and the pptx slide file has to be fetched. In Anthropic's Eval-Driven Agent Development workshop, starting a Claude Managed Agents session and downloading that file is the job of `src/create-slides.ts`. A participant who wants a deck for the single `technology` task types `npm run create-slides -- technology`, while `npm run create-slides -- --all` covers all of the tasks.